**Q: A member got through the browser step, pasted a gateway token into the Claude add-in for Outlook, and hit "Connection failed". Are our console settings not reaching her?**

They are. When signing in to Claude for Microsoft 365, "Connection failed" means the add-in already has your organization's settings from the Enterprise Admin Console but can't connect to your provider. Ask her to select "Copy error details" and send you the text, then look that error up in the troubleshooting guidance for third-party platforms. Because you use a gateway, also check CORS: the gateway must allow requests from `https://pivot.claude.ai`, including the `authorization` header. If she needs to enter another credential, she selects "Go back".